Typing `/comps`, `/dcf`, `/earnings` or `/ic-memo` in a session works after the plugins that supply those slash commands have been installed. Skills need no such command, because they activate automatically whenever relevant, and the installed agents can be found in Cowork dispatch. The plugins in question are those of Claude for Financial Services, which Anthropic publishes at `anthropics/financial-services` on GitHub.